A newsroom's copy-editing agent keeps its own running style notes. One morning it starts applying an odd capitalization rule, and nobody knows when that rule entered the notes or what the text said before. A developer proposes a nightly script that backs up every file.

If the notes are in a memory store, the history already exists. Memory stores are the beta Claude Managed Agents feature for text documents that persist across sessions, and each document is called a memory. Every change to a memory creates a memory version, which is immutable: it can't be altered after the fact.

Those versions supply an audit trail for everything the agent writes, so the team can trace the change that introduced the rule. They also give point-in-time recovery, so the earlier wording can be brought back. A nightly backup would capture one state per day, while versions record each change.